Before a citywide festival, the team behind an event-guide chatbot wants two answers. How much Claude traffic is the whole company allowed, and how much is allowed for the chatbot's own workspace? So far the numbers come from an old note in a wiki.

The Claude Platform Admin API lists rate limits at both levels. `GET /v1/organizations/rate_limits` returns them for the entire organization, and `GET /v1/organizations/workspaces/{id}/rate_limits` returns them for the one workspace whose ID is in the path. The `ant` CLI has a matching pair: `ant beta:organization:rate-limits list` for the organization and `ant beta:organization:workspaces:rate-limits list` for a workspace.

```bash
ant beta:organization:rate-limits list
```

Both lists are paginated, so a script should page through them instead of assuming a single response. On API version `2026-10-21`, the responses carry `group.type` in place of the old `group_type` field, and no error reports the missing field.